An unusable customer-managed encryption key in the default workspace affects Claude API organization webhooks (beta) unevenly. An endpoint depends on the key once the key has encrypted any of its values. While Anthropic can't use the key, these operations fail:

| Operation | Endpoints affected |
| --- | --- |
| Deliveries, all event types | Key-dependent ones |
| Get, delete | Key-dependent ones |
| List | All, when any endpoint is key-dependent |
| Create, update, replace secret | Usually all |